# Reference: who rebuilds what the Claude Desktop on 3P import leaves out

When an organization moves from Claude Enterprise to Claude Desktop on 3P (the desktop app running on a third-party inference provider), the import brings over chats and projects. Several kinds of customization have to be carried over separately, some by each user and some by admins.

| Item | Who acts | What to do |
|---|---|---|
| Memory | User | It is in an export, but the import skips it. Copy it by hand. |
| Personal instructions | User | Copy the text from Instructions for Claude in claude.ai settings, called Instructions in the newer Settings layout. |
| Skills a user built | User, or admin for everyone | Download them from Customize > Skills. Admins can share skills across the organization through a plugin marketplace. |
| Connectors | Admin | Set them up as managed MCP servers in the new configuration. |
| Custom roles and model access | Admin | Set them up again at the provider and in the new configuration. |
| Shared project instructions and reference material | Team or admin | Package them as a skill or plugin and distribute it to everyone. |
| Shared files | Team | Keep them in existing file sharing or repository tools. |

The last two rows follow from how projects work in Claude Desktop on 3P: each project lives on one user's computer and isn't shared with other users. A skill or plugin gives everyone on a team the same starting point.